**Can I keep angle brackets by putting the placeholder somewhere other than the description?**

*Our team convention is `<branch>` for arguments and I'd rather not switch styles. We use the skill in Claude Code, and we also upload it to claude.ai.*

Yes. Remove the placeholder from the description, where Claude Code would show `<` and `>` as `&lt;` and `&gt;`, and give it its own `argument-hint` line in the `SKILL.md` frontmatter:

```yaml
---
description: Deploy a branch to staging
argument-hint: <branch>
---
```

Claude Code shows the hint after the command name. Because you upload the skill to claude.ai, check whether `argument-hint` is accepted there before you make the change. The same check is needed for uploads to the Skills API. The alternative is `[branch]` in the description, which displays as typed.